Keeping an agent's shell commands away from certain hosts in self-hosted Claude Managed Agents is done at the container, VM, or other sandbox where the worker runs. The worker is the program that executes those commands, and no command has more or less network access than the worker itself. Connections that deliver stored credential values to hosts you have listed come from another part of the deployment, which exists only if you choose to run it: the egress gateway.